**Estimating migration work for Claude Opus 5.6. Is refusal handling a rewrite or a no-op?**

That depends on the model you are leaving. A refusal is a Messages API response with `stop_reason: "refusal"`, with its category in `stop_details.category`.

Coming from Claude Opus 5.5, code that already reads a refusal needs no change, so budget nothing for that piece. Coming from Claude Sonnet 5.5, the categories on Claude Opus 5.6 differ from the ones you know. If that code branches on the category, add a branch for `cryptanalysis`, the category for cryptography and math research refusals, and review the rest of your branches.